A travel-booking company has internal tools in several languages, and each contains a hand-written loop that tracks cursors to list the machine identities in its Claude organization.

The Anthropic SDKs make those loops unnecessary. For the Workload Identity Federation (WIF) list endpoints in the Admin API, covering service accounts (non-human identities), federation issuers and federation rules, the SDK fetches further pages on demand during iteration. The construct depends on the language: `for` in Python, `for await` in TypeScript, `Paginate()` in C#, `ListAutoPaging()` in Go, `autoPager()` in Java, `pagingEachItem()` in PHP, `auto_paging_each` in Ruby and `auto_pager()` in Rust. The `ant` CLI fetches further pages too. In Python, with an `org:admin` OAuth token in `ANTHROPIC_AUTH_TOKEN`:

```python
client = anthropic.Anthropic()

service_accounts = client.organization.service_accounts.list(limit=20)

for service_account in service_accounts:
    print(f"{service_account.id}: {service_account.name}")
```

Here `limit=20` sets the page size, and the loop continues onto later pages.